# Design note: identity and credential handling for HubSpot in Claude Tag

This note follows the HubSpot credential that Claude Tag uses, from its creation to its use in a request.

**Owner.** The credential is Claude's own. Claude Tag's HubSpot connector does not run on a person's credential, so no team member's HubSpot login is what Claude presents.

**Form.** The credential is a token issued to a private app, which an admin creates in HubSpot. Scopes are chosen at that point, and the admin selects the read scopes that the team needs. Three are typical: `crm.objects.contacts.read`, `crm.objects.companies.read`, and `crm.objects.deals.read`.

**Attribution.** HubSpot's audit log treats the private app as an identity in its own right. Someone reviewing that log for Claude's activity therefore looks for the private app.

**Entry.** The admin hands the token to Claude Tag through the HubSpot connect form, in the field labeled **Claude's private app token**. The form's second field, **Allowed websites**, arrives preset to `api.hubapi.com`.

**Use.** The Agent Proxy is the component that injects the credential. It does so at the network boundary, outside the sandbox.

| Question | Answer |
| :- | :- |
| Whose credential reaches HubSpot? | Claude's own, not a person's |
| What produces the token? | A HubSpot private app with read scopes |
| Which identity does HubSpot's audit log show? | The private app |
| Which host is preset under Allowed websites? | `api.hubapi.com` |
| What injects the credential, and where? | The Agent Proxy, at the network boundary outside the sandbox |